**Tracking the SSO seat tier assignment switch in the Claude Compliance API**

Whenever seat tier assignment through single sign-on (SSO) is switched on or off for an organization, the Claude Compliance API adds an activity to the feed served by `GET /v1/compliance/activities`. Reading `enabled` gives the setting as it stands after the toggle. Reading `previous_enabled` gives the earlier setting, provided the field is present and not null. Filter `activity_types[]` on `org_sso_seat_tier_assignment_toggled` to retrieve these records.